**Q: Checking my reading of the fraud-detection skill in `anthropics/healthcare`: SKILL.md only coordinates, and the calculations happen somewhere else?**

That reading is right. The entry `SKILL.md` in Anthropic's fraud-detection skill orchestrates the workflow and never does the math. The workflow is `workflows/investigate.js`, a Claude Code dynamic Workflow that runs three stages: Detect → Adjudicate → Synthesize. Detect runs the deterministic sweep, Adjudicate reviews findings that need judgment, and Synthesize writes investigator narratives. Afterwards, `scripts/apply-stages.js` performs the stage merge, turning the workflow's return into `referrals.adjudicated.json` and `referrals.final.json`:

```bash
export FRAUD_OUT_DIR="<abs path from step 3>"
node "${CLAUDE_PLUGIN_ROOT}/skills/fraud-detection/scripts/apply-stages.js"
```

`FRAUD_OUT_DIR` is the run directory created in step 3 of the skill.